**C#: what decides handler order for a single request?**

*Our Anthropic C# client is created with a logging handler in `Handlers`. For one call I want a timing handler too. Do I name only the new one and let the SDK tack it on?*

The C# SDK doesn't tack it on. Its middleware (handlers that run before a request goes out and after the response returns) works differently for a single request: you set a whole new list of handlers for that request. Nothing is appended to the client's list, so put the logging handler in the new list if you want it to run. The handlers then execute in list order, each wrapping the next. With logging first and timing second, logging wraps timing. All the other Anthropic SDKs place the added middleware after the client's own.